**Can I tell from a trace which beta features a Claude Messages request turned on, what its token cap was, and whether it asked for JSON?**

All three are attributes of the `anthropic.messages.create` OpenTelemetry span, which comes from the Anthropic SDK and the Claude API. The beta names in the request's `anthropic-beta` header appear in `anthropic.beta`, a string array. The cap is `gen_ai.request.max_tokens`, an integer equal to the request's `max_tokens`. For the output format, `gen_ai.output.type` has the value `json` when the request sets the format to JSON. For any other request that attribute is absent, so filter on its presence or on the value `json`.